**A local tool server that won't start**

Tomás, a bootcamp student, tries to launch his first tool server for Claude and gets `failed to listen on 3000`.

His project is an MCP server, a program that gives Claude callable tools. It is a single JavaScript file, `server.mjs`, built with the MCP TypeScript SDK. He starts it from his `mcp-quickstart` folder:

```bash
node server.mjs
```

A healthy start prints the address, and the process keeps running:

```text
quickstart-server listening on http://localhost:3000/mcp
```

The `failed to listen on 3000` message means another program is already using that port. Tomás needs to stop that program and run `node server.mjs` again. Once the listening line appears, he leaves that terminal open so the server stays up. His `curl` tests and Claude Code commands go in a second terminal window.